**Why local Git credentials matter for a private plugin marketplace**

A developer's machine that pulls a plugin marketplace from a private Git repository on its own relies on whatever Git credentials are already present on that machine. This per-machine fetch is how a plugin rollout through Claude Code managed settings works for a Team or Enterprise organization. It differs from a rollout through organization settings on claude.ai, where the organization's GitHub or GitLab connection reads the repository and members need no access.